**Q: I'm new to open source. What counts as a "Contribution" under the claude-tag-plugins agreement? Does it have to be something brand new?**

It doesn't have to be a standalone new work. The claude-tag-plugins Individual Contributor License Agreement (CLA) v2.2 defines a "Contribution" as any original work of authorship, and that includes modifications or additions to an existing work. You must have submitted it to Anthropic intentionally, for inclusion in, or documentation of, any of the products that Anthropic owns or manages. The agreement calls those products the "Work." An original edit to an existing plugin can be a Contribution under this definition, and so can documentation written for it.